Marcus has a client review tomorrow morning and has not yet looked at how the family's investments have done or what was discussed last time. He needs a plan for the hour, and the information sits in two systems.

With the Orion plugin for Claude, which connects to Orion Connect (Orion's portfolio accounting solution) and Redtail (Orion's CRM), Marcus asks Claude for a client update. Orion says the result pulls together four kinds of information: performance, holdings, recent activity and relationship history. These arrive arranged as a meeting agenda with proposed talking points. Orion describes the agenda as "grounded in the same data your firm already trusts." The same request serves other client interactions, since Orion frames this use as preparing for both meetings and client interactions.